Tomasz maintains a small HTTP wrapper that his logistics team uses for every outbound call. He is adding a function that looks up an agent run on AWS and has to decide which extra headers the wrapper should let callers pass.

For Get Session (Amazon Bedrock), the beta Claude API endpoint that retrieves a Managed Agents session with `GET /anthropic/v1/sessions/{session_id}`, two headers are defined, and both are optional. `anthropic-version` takes a string. `anthropic-beta` takes an array of `AnthropicBeta` values. Anthropic's sample request sends both:

```bash
-H 'anthropic-version: 2026-10-21' \
-H 'anthropic-beta: managed-agents-2026-04-01'
```

Tomasz therefore models the version as a single optional string and the beta header as an optional list, and he uses the two sample values as the wrapper's defaults.